**Block all workspace folders** is a checkbox in the **Allowed workspace folders** setting of Claude for Government, found under Sessions and access on the **Config** page of the admin portal. That setting decides which folders members can pick as a project folder in Claude Desktop, and its default is **Any folder**. Checking the box allows no folders at all. Claude can still work in Chat and Cowork, using folders that it creates inside its own sandbox.